**Q: I've used a few subagents at a time in Claude Code, but now I want to audit our entire codebase and have the results double-checked. What handles that scale?**

Use a dynamic workflow. In Claude Code, this is a script that Claude writes, which runs many subagents in the background and returns one result. Each subagent is a worker running its own loop in isolated context. Dynamic workflows are the choice in two situations: the work outgrows a handful of subagents, or you want findings cross-checked. Your audit meets both conditions, and it can cover the whole codebase with a second set of agents verifying each finding.